To tell a server error from a rate limit in Python code calling the Claude Messages API, branch on the HTTP status of the failed request: 500 for the former, 429 for the latter. The Anthropic Python SDK exposes that number as `e.status_code` on `anthropic.APIStatusError`. Successful calls stay in the `try` block, where `stop_reason` explains why Claude stopped generating.

```python
client = anthropic.Anthropic()

try:
    response = client.messages.create(
        model="claude-opus-5-6",
        max_tokens=1024,
        messages=[{"role": "user", "content": "Name three rivers."}],
    )
    print(response.stop_reason)
except anthropic.APIStatusError as e:
    if e.status_code == 500:
        print("Server error")
    elif e.status_code == 429:
        print("Rate limit exceeded")
```